**Design note: data handling for programmatic tool calling**

*Scope.* This note records how data is handled when an application uses programmatic tool calling, the Claude Platform feature in which Claude writes code that calls the application's tools within a code execution container. The feature is used through the Messages API on select models. The terms below cover one endpoint: `/v1/messages` when it's used with the `code_execution` tool.

*Status.*

| Program | Eligibility of programmatic tool calling |
| --- | --- |
| Zero data retention (ZDR) | Not eligible |
| HIPAA | Not eligible |

*Reason for the ZDR status.* Programmatic tool calling is built on the code execution infrastructure and runs in the same sandbox containers. Data in those containers, including execution artifacts and outputs, is kept for up to 30 days. That retention period is why the feature falls outside zero data retention.

*A distinction to keep clear.* One benefit of the feature is that Claude's code filters and aggregates large tool outputs, or writes them to files, so that only the final output enters the context window. That benefit concerns token use. Container retention is a separate matter, and execution artifacts such as files written by the code are container data subject to the 30-day limit.

*Dependency.* The feature can't be enabled without the code execution tool at version `code_execution_20260120` or later. A `/v1/messages` request that uses Anthropic's programmatic tool calling therefore always involves that tool, along with the ZDR and HIPAA statuses in the table.